**Weird one: a file I mounted in a Claude Managed Agents session seems to have a second ID that doesn't match my upload. Did I upload it twice by accident, and is it using up my quota?**

A second ID is the expected result of mounting. When an uploaded file is mounted in a Claude Managed Agents session (beta, header `managed-agents-2026-04-01`), a new `file_id` is created that references the instance of the file inside that session. You see one ID for the original Files API upload and another for the session's copy.

These session copies do not count against your Files API storage limits. The field name varies by SDK: `fileId` in Java, `fileID` in PHP, and `FileID` in C# and Go.